**Q: We run Claude Fable 5 through `bedrock-mantle` today. How far up the Fable line can we go while staying on this endpoint?**

One step, to Claude Fable 5.1. Amazon Bedrock's `bedrock-mantle` endpoint, which offers Claude through the Messages API at `/anthropic/v1/messages`, serves two Fable models, and both are open to all Amazon Bedrock customers: Claude Fable 5 as `anthropic.claude-fable-5` and Claude Fable 5.1 as `anthropic.claude-fable-5-1`.

Claude Fable 5.2 is a different case. Amazon Bedrock serves it on the `bedrock-runtime` endpoint only, which is the endpoint for the `InvokeModel` and `Converse` APIs. Using Fable 5.2 on Amazon Bedrock therefore means calling `bedrock-runtime` instead of `bedrock-mantle`.